**We submitted our application to offer Enterprise Frontier Safeguards to customers on Amazon Bedrock. How can I tell whether it went through?**

Anthropic reviews each Enterprise Frontier Safeguards (EFS) platform application, and you can check the outcome from the AWS CLI:

```bash
aws bedrock get-trusted-access-program \
  --program-identifier anthropic-efs-platform \
  --region us-east-1
```

You're approved when the command returns the status `eligible`. Make sure the identifier is `anthropic-efs-platform`, the platform program you applied to. Approval isn't the final step. You still turn off EFS and Enterprise Data Controls at the account level and then enroll the AWS account in the platform program.